Getting from a generated application design to a build involves two things that a user can do: review the design conversationally in Claude, and carry it into the Pega Platform for build. The designs that can take this route are the ones Claude generates through the Pega Blueprint connector, which exposes the engine of the AI-powered design tool Pega Blueprint.